**Symbols that don't match a colleague's screen**

Helen supports staff at a school district where many machines run Windows 10. A teacher who codes on the side sent her a capture from Claude Code showing a square-root sign beside one connected tool and a multiplication sign beside another. Helen's own screen shows check marks and crosses, and she suspected a broken install.

The difference comes from the console. The output is from `claude mcp list`, which shows the status of each MCP (Model Context Protocol) server, the services that give Claude Code extra tools. Its indicators normally use `✔` and `✘`. Some legacy Windows consoles, such as the default console on Windows 10, don't support those Unicode glyphs and display `√` and `×` in their place. The teacher should read `√ Connected` as `✔ Connected`, meaning ready to use, and `× Failed to connect` as `✘ Failed to connect`, meaning the server didn't respond.